SEP-2243 (created 2026-02-04) mirrors Model Context Protocol request fields into HTTP headers on the Streamable HTTP transport and defines no size limit for them. It asks clients to be ready for rejection instead: they SHOULD gracefully handle `413 Request Entity Too Large` or `431 Request Header Fields Too Large` responses. Servers and intermediaries already use these standard HTTP status codes to reject oversized headers. The recommendation belongs to the design as accepted, and the current MCP specification is authoritative.